**My image-heavy job for Claude is only 30,000 requests but adds up to about 400 MB. One batch? And how long do I have to collect the output?**

Split it. A batch in the Claude Message Batches API holds up to 100,000 requests or 256 MB. Your request count is far below the first limit, but 400 MB is over the second, so the job needs at least two batches, each within 256 MB.

Results stay available for 29 days. That window is counted from the batch's creation, not from the moment processing ends, so the time a batch spends running (up to 24 hours) comes out of the 29 days. Copy whatever you want to keep into your own storage before the window closes.